An infrastructure engineer has a habit of adjusting Claude Code in the middle of a long debugging conversation. She switches the model for one question, raises the effort level for the next, and toggles fast mode when she is in a hurry. She wants to know whether all this switching has a cost of its own.

According to Anthropic's webinar "Maximizing Value from Claude Code", it does. Claude Code benefits from prompt caching, which lets a session's history be billed at a reduced price while it stays cached. The webinar names three changes that break the cache: the model, the effort level and fast mode. Those are exactly the three settings she keeps touching.

The webinar does not treat these changes as off limits. It teaches viewers to identify which changes break the cache and the right moments to make them, so that the history keeps its cached price.